**Testing and troubleshooting an organization's Claude Code policy delivery**

Before a changed server-managed settings payload goes out to everyone in the organization, validate it on a test machine with this Claude Code command:

```bash
claude doctor
```

If settings from the claude.ai console don't seem to arrive on a developer's machine, the text to look for in a debug log is `Remote settings`. That log comes from launching with `claude --debug-file <path>`.